`inference_hooks_not_checked_reason` is an optional field on the `claude_project_file_uploaded` activity, which the Claude Compliance API returns from `GET /v1/compliance/activities` when a file was uploaded to a Claude project. It takes one of three strings, `"circuit_breaker_tripped"`, `"failed_open"` or `"unspecified"`, or it is null. On the related `claude_project_document_uploaded` activity, the field of the same name explains why a document was stored with no verdict from the Inference hooks endpoint, and its absence does not prove that a check ran.